**Is telemetry on or off if I never set either key? We use a bootstrap server.**

With a bootstrap server it is off. Claude Desktop on third-party (3P) has two telemetry keys: `disableEssentialTelemetry`, for crash reports, error stack traces, and performance timings, and `disableNonessentialTelemetry`, for product-usage analytics. Both default to `false`, which leaves telemetry on. When devices get their configuration from a bootstrap server, though, both keys count as `true` until the server's response sets them.

If you want your fleet to keep sending product analytics, have the response set both keys to `false`. Setting only `disableNonessentialTelemetry` to `false` isn't the right setup, because in Claude Desktop 20.24353.0 or later `disableEssentialTelemetry` also stops product analytics.